**A recommendation buried at the end**

Picture a troubleshooting assistant on the Claude API that gives background first and names the fix in its last line. The model writes tokens in sequence, so the fix is the last thing produced, and the early text gives the user nothing to do. Reversing the order puts the fix in the earliest tokens and the background behind it. The place to set this is the output shape, the prompt's description of how an answer should be laid out, ideally with an example. When latency is the goal, the shape should lead with whatever the user acts on.